An executive director at a river conservancy has never learned to build queries in Raiser's Edge NXT, and he assumes that asking Claude about donors takes special syntax and one question at a time. With the Blackbaud connector in Claude, neither is required. Requests can be phrased naturally, as if he were asking a colleague down the hall, and several requests can be combined when that helps. Before a lunch with a supporter, he might write one message:

"Show me the profile for Jane Smith, list her donations over the past year with amounts and campaigns, and draft a thank-you email for her latest gift."

That message uses her full name and a time period, both recommended for this connector. He should review the drafted email before sending it.